Feedback loops are one of two guards that an Agent Skill should place around its riskier work, and validation or verification steps are the other. Each has its own trigger. Quality-critical tasks call for feedback loops, while critical operations call for validation or verification steps. As an example of the latter, a Skill that updates PDF form fields can have Claude write a `changes.json` plan and check it with a script before any change is applied. Authors should confirm both guards before sharing the Skill.